Claude 4.7 and later models don't accept a manual thinking budget. When a Claude API request to one of them includes `budget_tokens`, the field used by extended thinking, the API returns a 400 error. The same field is spelled `budgetTokens` in the Java and PHP SDKs and `BudgetTokens` in the C# and Go SDKs. Requests to these models have to move to adaptive thinking, where Claude chooses its own amount of reasoning:

```python
thinking={"type": "adaptive"}
```